**What do "pinned key" and "app proxy" mean in Claude Desktop on 3P's proxy rules? Are they the same thing?**

They overlap but aren't identical. The pinned key is one of two managed configuration keys: `egressProxyUrl`, which names a proxy, or `egressProxyPacUrl`, which names a PAC (proxy auto-configuration) script. The app proxy is whichever proxy the app ends up using: the one from the pinned key when a key is set, and otherwise the one from the operating system's proxy settings, with PAC rules applied per request. A device with no pinned key still has an app proxy, taken from the OS. Pinning requires Claude Desktop 1.44121.1 or later.

```json
{
  "egressProxyUrl": "http://proxy.example.com:8080"
}
```